**Design note: two kinds of money in a Claude API latency project**

Planning documents for latency work tend to contain a single dollar figure. Two separate decisions hide behind it.

**The measurement budget** pays for finding out. Timing a change means sending real requests to the Claude API, for the current setup and the changed one on the same tasks within the same run. Those requests are billed, so each round of timing has an expected cost that should be estimated and approved beforehand.

**The cost limit per task** governs what the application may spend on each completed task once a change is adopted. Approving the first amount says nothing about the second. A manager who allows fifty dollars of test runs has not agreed to a more expensive service. Until someone picks a per-task limit, or says that speed is wanted at any price, the working limit is no extra cost.

*Consequence for paid levers.* Fast mode costs money, so it is proposed with its price and stays out of the code until a chosen limit covers it. Reducing output tokens shortens the same part of the wait, the time spent generating the response, without adding cost. It belongs in the comparison so that the paid lever is not the only answer. It still needs an eval to show that quality held.

*Consequence for targets.* Suppose the goal is written as "p90 under 10 s", where p90 is the 90th percentile of the measured wait. The wording commits the project to a metric and a percentile, and the timing data has to include enough tasks to show that percentile. More tasks mean more billed calls. A small budget yields directions with rough sizes, and a report built on it should say so plainly. Such a report can't claim that the target was met if the data is too thin to show p90.